A litigation associate represents a furniture retailer whose supplier delivered one flawed batch out of several scheduled for the year. He asks whether any defect justifies rejecting that batch, or ending the whole agreement. The claim-chart skill in the litigation-legal plugin of Anthropic's claude-for-legal GitHub repository treats this as an installment contract under U.C.C. § 2-612.

According to the skill, the perfect-tender rule does not apply there. It is replaced by "substantial impairment of the value of the installment." To show an aggregate breach across the deal, the standard is "substantial impairment of the value of the whole contract." The skill's baseline for comparison is common-law breach or the single-delivery breach framework of U.C.C. § 2-711, and it says the § 2-612 analysis is materially different from single-delivery breach. The associate should therefore chart his evidence against the two substantial-impairment tests, then verify the draft himself.